**Quick eligibility check: is GitHub access in Claude Managed Agents HIPAA eligible, and which API routes do the data handling terms cover?**

It is not. Claude Managed Agents (beta) is not eligible for HIPAA, and that status extends to every sub-feature of Managed Agents. GitHub access, where a session mounts a repository and the agent uses the GitHub MCP server, is one of those sub-features, so it is ineligible too.

The Managed Agents data handling terms apply to three endpoints:

- `/v1/agents`
- `/v1/sessions`
- `/v1/environments`

A typical GitHub setup involves all three kinds of object: an agent that declares the GitHub MCP server, an environment, and a session that mounts the repository.